**Q: I fixed a bug in doc-extract's `scripts/extract.ts` in anthropics/healthcare. The contracts MCP server picks that up automatically, doesn't it?**

It does not. The contracts MCP (Model Context Protocol) server in the anthropics/healthcare repository, home of the Claude for Healthcare plugin, bundles its own copy of the document extractor at `servers/documents/src/extract.mjs`. It keeps that copy so that its bundle stays self-contained. The doc-extract skill's description gives the instruction "port fixes to both." Your change to `scripts/extract.ts` also has to be made in `servers/documents/src/extract.mjs`, and a fix made first in the server's copy has to be carried back to the skill's script.